**"Progress update": two meanings on Claude Platform**

"Progress update" names two different things on Claude Platform. In the thinking feature, under the topic "Progress updates between tool calls", it is a note that Claude itself writes. With async tools on the Messages API, it is a result that the application sends in a `tool_result` block for a call that is still running. The direction differs: the first comes from Claude, and the second goes to Claude.